# Design note: two limits on Claude Code's trust check

Two Claude Code commands, `claude remote-control` (alias `claude rc`, which starts Remote Control server mode) and `claude ultrareview`, refuse to run in a directory you haven't trusted. Trust normally comes from accepting the workspace trust dialog in `claude`. Both commands share two limits.

## The home directory is never remembered as trusted

For security, the dialog doesn't save trust for your home directory. The usual advice of running `claude` once and accepting therefore has no effect there. `claude rc` says so directly and tells you to start it from a project directory where you've accepted the dialog once. Before v2.1.214 it showed the generic "run `claude` first" message instead, which couldn't work in that location.

`claude ultrareview` reports `Error: Workspace not trusted. <folder> is your home directory` and exits with code 1. You can move to a project directory after accepting the dialog there, or append `--trust-workspace`. That flag is only for code you trust, because it lets git and Claude Code run programs named in the folder's git configuration and project settings.

## The question needs room on screen

Trusting a directory turns things on, and each command has to show that before you answer. `claude rc` stops with a variant of `Error: Workspace not trusted.` when the terminal is too small or reports no size; enlarge it or switch to a normal terminal window and retry. (Before v2.1.284, `claude rc` didn't ask at all, even in a terminal.)

`claude ultrareview` prints `Error: Workspace not trusted. This terminal ...` and exits with code 1, with no review started, when the terminal reports no row and column count or can't fit the question and its warnings. Use a larger terminal or one that reports its size. Outside the home directory, accepting the dialog once in `claude` stops later runs from asking.